A small team behind a knitting-pattern app wants an agent to rename a confusing function across the codebase, save the change and get it back onto GitHub. They assume they must build a custom "commit" tool and a custom "push" tool.

Neither tool is needed in Claude Managed Agents. When a session mounts a repository through a `github_repository` resource, the agent can read the files, edit them, commit and push. It performs the `git` commands through the `bash` tool, so `bash` must be available to it.

The resource has a firm limit: it gives filesystem and git access only. The knitting team's agent can leave a pushed branch on GitHub, but the resource alone does not let it generate a pull request. Pull requests also require access to the GitHub MCP server, which supplies the `create_pull_request` tool.